Finding out which files an agent saved to `/mnt/session/outputs/` during a Claude Managed Agents session takes one Files API List request. Over HTTP it is a `GET` on `/v1/files` with a `scope_id` query parameter, written `GET /v1/files?scope_id=...`. An SDK caller supplies two things together: the session filter and the beta identifier `managed-agents-2026-04-01`. Written in TypeScript syntax, the full call is `client.beta.files.list({ scope_id, betas: ["managed-agents-2026-04-01"] })`.